**Our executor opens every new tab at `https://example.com/docs`, which soon forwards elsewhere. Won't Claude be stuck with a stale address if I report the first one?**

Report the first one anyway. When you answer `new_tab` in the Claude API's browser use tool (`browser_toolset_20260801`), the new tab's `url` in the `browser_state` tab inventory should be the address the tab was opened at, here `https://example.com/docs`, and not its redirect target. The API puts that value into the `Created new tab with tab_id: {tab_id}, URL: {url}.` message. The address doesn't stay frozen: results that come afterward list the URL the tab has at that moment, so the destination is reported then.